The zoom-oauth skill in the partner-built Zoom plugin (anthropics/knowledge-work-plugins) recommends storing Zoom tokens differently depending on the flow. Server-to-Server (S2S) OAuth has a single token for the entire account, so the skill pairs it with Redis as ephemeral storage. User OAuth produces a token set for each user, and the skill places those in a persistent database; its production example for that case uses MySQL.